Gwen, a chief of staff preparing her company's Claude Enterprise launch, has an empty grid with teams down the side and Claude tools across the top. She would like to see how someone else filled one in.

Claude Academy's example organization, Pluto, is a worked model for assigning surfaces, the places where members use Claude. Pluto gives Claude chat and Claude Cowork to every group, because its objective is broad daily use. Claude Code goes to Engineering and Platform, whose daily work is writing code, while Payments-eng waits for it until Pluto's visibility reporting is in place. The remaining surfaces phase in group by group as the work calls for them.

Gwen follows the same order: broad surfaces first, specialized ones next, and a reason beside each grant that comes from her own rollout objective or from the group's daily work.